**Q: New here, sorry if this is basic. Claude answers me fine in our Slack channels, but direct messages don't work. Where do I even start?**

Check first that your own Claude account is connected. In Claude Tag, one-to-one DMs run on your personal Claude account rather than the organization's agent, which is why channels can work while DMs don't. Testing this is simple: send a DM to `@Claude`, and if your account isn't connected, it prompts you to connect. If the account is already connected and DMs still fail, read the reply Claude sends. One possibility is your seat, since DMs need a seat that includes Claude Code or, on the Enterprise plan, Cowork access on a **Standard** seat or a usage-based **Chat** seat.